An IT administrator at a logistics company notices that developers keep cloning repositories that bring their own tool servers along, and some add more in their personal files. She wants Claude Desktop to stop picking those up.

The managed configuration key `strictPluginOnlyCustomization` fits this need. It blocks MCP servers, the servers that connect to Claude through the open MCP standard, when they come from users' and repositories' Claude Code files. Claude Desktop v19.56994.1 (2026-12-22) added the key, and the same release entry covered 19.56994.0, which some computers got first.

The type is `enum[]`. With MDM, she deploys the key under that name by plist or registry. For a local file or bootstrap remote configuration, the JSON is:

```json
{
  "workspace": {
    "strictPluginOnlyCustomization": ["mcp"]
  }
}
```